A PHP developer at a community theater script library wants to email moderators the reason whenever a member gets restricted, and finds no reason in the notification format.

User profile events, part of organization webhooks (beta on the Claude API, header `webhooks-2026-10-07`), carry IDs and not the enforcement action or the profile. The handler passes `data.id`, the profile's ID, to `GET /v1/user_profiles/{id}` and reads `reason` from the entries in `enforcement_actions`. The SDK calls include:

| Language | Method |
| --- | --- |
| PHP | `$client->userProfiles->retrieve()` |
| Java | `client.userProfiles().retrieve()` |
| C# | `client.UserProfiles.Retrieve()` |
| Rust | `client.user_profiles().retrieve()` |
| Python, Ruby | `client.user_profiles.retrieve()` |

A `404` from this request means that the profile was deleted. Anthropic doesn't send user profile events, because delivery isn't live, so the handler can be written now but won't be called.